Adding a colleague to the alert emails of a self-hosted Claude Managed Agents server means that they receive all of them, since every alert goes to the entire list of addresses. Enter the address by itself: `dana@example.com` fits, and `Dana <dana@example.com>` doesn't, because display names aren't allowed. The list has no default and is one of the required email settings. It is kept in `mail.recipients`, and the corresponding environment variable is `CMA_MAIL__RECIPIENTS`.